**Decision guide: which data should Claude draw on for a sales analysis in Claude.ai?**

Claude.ai offers several ways to get information into a sales report. Choose according to where the information lives and how current it must be. A connector, mentioned below, is a link that lets Claude access data in one of your tools.

| Your need | What to use |
|---|---|
| Current CRM metrics, refreshed on request | The HubSpot connector, enabled under Settings > Capabilities |
| Business context that is not in the CRM | An uploaded file, such as a quarterly sales goals document |
| A comparison with the wider market | Research |
| Internal factors tracked in other tools | More connectors, such as Google Drive or Asana |

**Connector or CSV?** An uploaded CSV is frozen at the moment of export. If you expect to rerun the report, prefer the connector: Claude reads sales data and pulls metrics on demand, and you can request a new version with the latest HubSpot numbers without exporting or copying anything.

**When is an upload still useful?** Use one for material the CRM does not capture. A goals document, for instance, helps Claude fit its analysis to your business.

**When to enable Research.** Turn on Research and ask for market context when the question points outward. Claude can then set your internal figures against current market intelligence, for example your win rate and sales cycle against benchmarks for SaaS companies of similar size.

**When to add connectors.** If you want to know what is influencing performance, connect the tools that hold those factors. Claude can pull competitive intelligence from Google Drive while it analyzes win rates, or cross-reference Asana milestones with pipeline velocity to show how product launches affect sales momentum.